A 404 from the Claude Compliance API's effective settings endpoint is returned in two cases: the organization is unknown, or it sits outside the organization hierarchy that the API key belongs to. The value to check is the UUID supplied as `organization_id` in `GET /v1/compliance/organizations/{organization_id}/settings`, which is the single path parameter. Two headers accompany the call: `anthropic-version`, and `x-api-key`, which is marked optional.